**Java chat code built on plain strings needs no message edits for SDK v3 (Claude API)**

A Java program that adds each turn as text and appends Claude's replies to the next request can keep those calls when moving from SDK v2 to v3 (API version `2026-10-21`). The messages it sends serialize as before, apart from beta system messages, where `role` now comes before `content`. The calls that carry over are the `String` forms of `addUserMessage`, `addAssistantMessage`, and `addSystemMessage`, `addMessage` given a `Message` or `MessageParam`, and `Message.toParam()`.